An administrator at a software consultancy already limits which models staff can select in Claude Code. She later gives the `/model` picker a custom row for another model and assumes that listing it there is enough to make it usable.

It isn't. The `modelPicker` setting (Claude Code v2.1.242 or later) decides which rows the picker offers and how they are labelled, but an `availableModels` allowlist still applies to those rows. Listing a model in `modelPicker` doesn't exempt it from the allowlist.

Her next step would be to add the listed model to `availableModels`, and that step has a side effect. A specific model ID in the allowlist narrows its family's wildcard entry, so the edit changes more than the one row she cares about. She should review the allowlist's merge behavior before adding the ID.